Priyanka does bookkeeping for small firms and has never written down what her best customer looks like. She asks how Claude can judge whether a new lead suits her practice.

In Anthropic's small-business plugin, the lead-triage skill scores HubSpot leads on four dimensions, and one of them is company fit. It compares a lead's industry and employee count with the owner's ICP, or ideal customer profile. The default ICP is any industry and 1–50 employees, so a 12-person firm in any line of work falls inside it and a 200-person firm does not.

Where the values come from matters for how Priyanka keeps her records. The skill tells Claude to read industry and employee count from the company associated with the lead in HubSpot, not from the contact record.